Rosalind runs a grant-proposal reviewer on Claude Opus 4.5 (`claude-opus-4-5-20251101`) and has two dials in her config. One is a token allowance for reasoning and the other is an effort level. She suspects they do the same job and is about to delete one.

They do different jobs, and on Claude Opus 4.5 they work together. The allowance is `budget_tokens`, the parameter of extended thinking on the Claude API, and it sets how deep the thinking goes. Effort, on this model, shapes the whole response. When Rosalind wants deeper reasoning about a proposal's finances, she should change `budget_tokens`, since adjusting effort isn't the way to change the thinking under extended thinking. When she wants to influence the response overall, effort is the dial to turn. Extended thinking is a deprecated setting, but it remains supported on Claude Opus 4.5.